**The S&P Global single-company earnings preview skill**

Anthropic's `anthropics/financial-services` GitHub repository includes a partner-built S&P Global plugin. One of its skills, named `earnings-preview-single` and stored in `plugins/partner-built/spglobal/skills/earnings-preview-beta`, produces a concise equity research earnings preview for one company. It draws on four kinds of material: the most recent earnings transcript, the competitor landscape, valuation and recent news. The result is a self-contained HTML file.

The skill's Length Rule shapes that file. The report targets 4-5 pages when printed and is meant to be dense with figures and data. Long multi-paragraph narratives are ruled out in favor of tight, punchy bullet points, and the skill states that "Every sentence must earn its place."

Two further rules make the report traceable. The first limits where information may come from. With zero exceptions, the skill allows only two data sources, both reached over MCP, the open standard the plugin's skills are built on: the Kensho Grounding MCP (`search`) and the S&P Global MCP (`kfinance`). A statement that cannot be traced to a `kfinance` function call or a Kensho `search` call stays out of the report.

The second is the Hyperlink Rule, which the skill marks as strictly enforced. Each claim, whether a number or a qualitative statement, is wrapped in a link to its entry in the report's Appendix, and each unique claim gets a sequential reference ID such as `ref-1` or `ref-2`. The skill's own example is:

```html
<a href="#ref-1" class="data-ref">$152.3B</a>
```

Writing `$152.3B` as plain text breaks the rule. The links look subtle on the page: navy color, no underline, and a dotted underline that appears on hover.